A services firm may want to demonstrate that its practitioners can design and deliver Claude solutions for clients. Anthropic says its role-based Claude certifications serve that purpose for Claude Partner Network members. Practitioners take a proctored, identity-verified exam for a credential such as Claude Certified Developer: Foundations or Claude Certified Architect: Professional, and each person who passes gets a digital badge.